A marketing coordinator at a nonprofit wants to manage LinkedIn posts through Claude and has been asked by her director what has to be in place first. She needs a definite list before requesting approval.

For the Taplio plugin on the Claude marketplace, Taplio names these requirements:

1. A Taplio account.
2. A plan on that account that includes API access.
3. The user's LinkedIn connected to it.

The plan condition is the one to check closely, because having an account is not enough unless its plan includes API access. The requirements follow from how Taplio says the plugin works: it runs on the user's own Taplio account, connected to their LinkedIn. Taplio also states that there is nothing to install or host, so her list for the director needs no software or server.